The `mcp-client-2026-09-15` header has to accompany every request whose history carries an `mcp_tool_listing` block, the block that starts a response when the API fetched an MCP server's tool list. The assistant message holding such blocks should be returned just as it arrived, with the listings left in. Later requests then reuse the list and do not ask the server again. This beta is available on the Claude API and on Claude Models on Google Cloud (Anthropic managed).